`/color` is a built-in Claude Code command that changes the color of the prompt input. Its value shows when you work in parallel. The Claude Code team runs 3–5 sessions at once, and giving each one a different prompt color lets you tell them apart at a glance.